`buildChain`, a function of the example `zoom-general` router in the partner-built Zoom plugin (anthropics/knowledge-work-plugins), links related Zoom skills to the primary one. A webhooks or websockets signal adds `zoom-rest-api`, since event channels often pair with REST resource management. MCP and REST signals together add both `zoom-rest-api` and `zoom-mcp`. The function also chains `zoom-meeting-sdk-web` behind a `zoom-meeting-sdk-web-component-view` primary, and it joins `contact-center` and `virtual-agent` when one is primary and the other's signal is set.

```ts
// Event channels often pair with REST resource management.
if (s.webhooks || s.websockets) chain.add('zoom-rest-api');
if (s.mcp && s.restApi) {
  chain.add('zoom-rest-api');
  chain.add('zoom-mcp');
}
```